**Q: I run a small research group and none of us has set up data integrations before. Are we on our own after signing up for Claude for Financial Services?**

You get help. Claude for Financial Services customers have a dedicated implementation team. That team helps you connect to the data sources most relevant to your workflows, and it provides training on how to get the most value from those integrations. The connections run through Model Context Protocol (MCP) connectors, which link Claude directly to financial data providers such as Daloopa and S&P Global. Your side still has to hold valid licenses for the providers you want to connect.